For a seminar paper, a graduate student needs a practitioner's own words on who should gain from AI in aid work. Anthropic's Q&A with Prosper Global, a humanitarian organization that uses Claude, supplies them. Nayid Orozco, AI Solutions and Delivery Manager at Prosper Global, said: "The way we most want to influence where AI goes in humanitarian work is pushing the benefits outward to local actors, rather than keeping them inside large organizations." The statement closed Orozco's answer on where AI takes the humanitarian sector. Its basis is Orozco's view that impact is actually made by local and hyper-local actors. In practice, Orozco said, Prosper Global sees real opportunity in helping its mostly local partners access and use AI too, not only using it itself.